**Q: Options for an inbound C&D in ip-legal: what are they?**

Step 4 of receive mode in the cease-desist skill, part of the ip-legal plugin in Anthropic's claude-for-legal repository, tells Claude to present 4-5 options with tradeoffs for a cease-and-desist letter you received. The skill lists six to draw from:

- **A**: comply quickly
- **B**: negotiate
- **C**: respond firmly (reject)
- **D**: ignore (and preserve)
- **E**: pre-empt with a declaratory judgment action or cancellation
- **F**: file to cancel the sender's mark at the TTAB (Trademark Trial and Appeal Board) or invalidate their copyright registration

Claude is then told to recommend one of them, with two sentences of rationale that are specific about why.